Choosing a Claude model for reading PDFs does not narrow the options, because all active models handle PDF processing, from `claude-haiku-4-5-20251001` to `claude-opus-5-6`. Teams checking maturity will find the capability marked stable. Those asking about zero data retention (ZDR) will find it eligible, subject to the restrictions that apply to Covered Models. The Claude Platform feature with these properties is PDF support.